**Checking my reading of the desk_agent eval in Anthropic's claude-cookbooks: if a policy lapsed and the loss happens on the very day it was reinstated, Acme covers it, right?**

Right. Step 9.1 of the live-call settlement procedure in the fictional Acme Insurance manual covers a loss on or after the reinstatement date. The excluded window, exclusion EXCL-07, starts on the lapse date and ends before the reinstatement date. The same step requires the date of loss to fall on or after policy inception, and it counts an endorsement only if its effective date is on or before the date of loss, a rule that applies wherever an endorsement matters later in the procedure. Coverage that is not in force gives the verdict DENY.